`renewed` and `lapsed` are two `action` values on `org_security_control_attestation_updated` activities in the Activity Feed of Anthropic's Compliance API. `renewed` marks a Security posture attestation saved again with the same value, and `lapsed` marks one that ended automatically. On both, `status` (the attestation's value) equals `previous_status` (its value before the change). A save with the same value that follows a `lapsed` activity is recorded as `renewed`, not `attested`.